A new hire at a sports league's tech office inherits a report full of event names containing words like "agent", "proxy profile" and "proxy rule". Nobody on the team remembers creating agents or proxies. They only set Claude up in Slack.

These are Claude Tag events from the Activity Feed, whose event names use their own vocabulary:

| Word in the event name | What it means |
| --- | --- |
| agent | A Slack channel or Slack workspace |
| proxy profile | A Claude Tag Bundle |
| proxy rule | A domain entry, or the hosts and paths that get a Bundle credential |

With that key, `ccr_agent_deleted` reports a removed channel or workspace, and `ccr_agent_proxy_profile_bound` reports an attached Bundle. A proxy rule has two meanings, so `ccr_agent_proxy_rule_created` can signal a new domain entry or a new credential. The Claude Tag API is in beta for Claude Enterprise organizations only.